**We built our own meeting interface on top of the Zoom Meeting SDK for Mac, and something that used to work is now broken. How can we tell whether our layer is at fault?**

Try the default UI first. For custom UI regressions on macOS, the troubleshooting guide in the Zoom plugin for Claude recommends verifying that the default UI still works, as a way to isolate problems in the custom layer. If the default interface behaves correctly while yours does not, your custom layer is the place to look. The guide's second recommendation applies after SDK upgrades: re-check your rendering dependencies and your feature-controller dependencies. If the breakage followed a move to a new Meeting SDK version, include that review.